Halfway through rolling out the Claude Office add-in, a systems administrator at a university selects `manifest.xml` in the Microsoft 365 Admin Center and gets an error instead of the next screen. He wants to know where to look.

The Admin Center validates the manifest, the XML file that carries the add-in's org-wide configuration, at the moment of upload. The setup wizard in Anthropic's claude-for-msft-365-install plugin says that an error at this point should already have been caught by `npx office-addin-manifest validate` in its manifest-generation step (Step 4), and that the thing to do is re-run that check:

```bash
npx -y office-addin-manifest validate manifest.xml
```

Outlook uses a separate manifest. If that file is the one being uploaded, the matching command is:

```bash
npx -y office-addin-manifest validate manifest-outlook.xml
```

The check runs through `npx`, so Node.js must be present on his machine.